**Save** on the **Settings** tab of the deployment's Keycloak client is the final step when a self-hosted Claude Managed Agents deployment gets a new key set. First, replace the set at once in two places in the realm that accepts the deployment's workload authorization grants: the **JWT Authorization Grant** identity provider and the deployment's client. Then click **Save** on that client's **Settings** tab. If the click is skipped, a removed key can keep working.